**My regex looks for signature lines starting with a hyphen in the transparency log checkpoint and matches nothing. What does the response really look like?**

The leading character is an em dash (U+2014), not a hyphen. `GET /v1/compliance/transparency_log/checkpoint` returns the newest checkpoint of your Access Transparency log (beta) as `text/plain`, in the C2SP signed note format. The origin, the tree size in decimal and the base64 root hash each take a line. A blank line follows, then one `— <origin> <base64>` line per key that signed. With illustrative values and a single signature:

```text
axt.anthropic.com/25f6429a-3293-49bf-afed-cb312911554b
1207
C6C4HzGRqDNlbu54LWCvpDX0NcB5DRTmLcjM4u5vWUI=

— axt.anthropic.com/25f6429a-3293-49bf-afed-cb312911554b q83vATBFAiEAvL8m…(base64)…
```

Allow for extra lines after the root hash and for more than one signature line.